Two data channels look alike, yet Claude fetches outside resources in one and gets blocked in the other. The platform engineer investigating has opened the blocked channel's settings three times and found nothing set there.

In Claude Tag (Claude working in Slack, on Team and Enterprise plans), an empty channel setting doesn't end the search. Settings live on scopes: the Slack page at the root, each paired workspace under it, and channels under those. Several settings on a scope's Advanced tab offer `Inherit`, which follows the scope above.

`Environment` is the cloud environment that a scope's sessions run in, and it sets their network access level. A channel with no `Environment` of its own can still run its sessions on one set on its workspace or on the Slack page. The engineer should open the Advanced tab on both of those pages and compare them with each channel's own.